Claude can work with messy or incomplete spreadsheet data. It handles inconsistent date formats, blank rows, notes written in cells and mixed formatting, and it organizes the records while building the new file. Users should therefore upload invoice records as they are, in whatever form they were tracked. Preparation time is better spent confirming that all the records are present than on formatting them perfectly beforehand.